Moving an application from an older Claude model to a Claude 5 or later model can switch thinking on even though the request body gained no new field. Claude 5 and later models, along with Claude Mythos Preview, think by default, and other models do not. Turning it back off is not guaranteed to be possible, because the option and the effort levels that allow it are model-dependent. The default in play is the one for an omitted `thinking` parameter, written `Thinking` in the C# and Go SDKs.